Use `condition` where the `claims` matcher falls short in a Claude Platform Workload Identity Federation rule. `claims` handles top-level string values only, whereas `condition` takes a Common Expression Language (CEL) expression and covers nested, numeric, boolean and complex claims such as lists and maps. Treat the expression as a security boundary: if it evaluates to `true` for more inputs than you intended, it grants broader access than you intended. Whenever the static matchers (`subject_prefix`, `audience` and `claims`) can express the constraint, prefer them.